**Briefing: Claude Code at Datadog, as of July 2026**

On July 21, 2026, claude.com published Michael Segner's article "How Datadog built a 'universal machine tool' for Claude Code." It describes how Datadog has an agent write specifications for a deterministic kernel named Temper, in place of having the agent write application code directly.

**Adoption.** According to the article, all of Datadog's engineers used AI coding tools for production code, and Claude Code drove at least two-thirds of that use.

**Kinds of work.** Engineers used Claude Code to generate personalized flows in their software development lifecycle, in four distinct categories:

1. *Targeted changes:* dozens of bug fixes that the article calls "gnarly," along with performance optimizations and bridges to existing services.
2. *Large refactors:* a custom protobuf parser refactored in three days, and a metrics control rewritten from FoundationDB to Postgres in under three months.
3. *Replacing large parts:* new sharding algorithms and autoscaling redesigns.
4. *Building entire systems:* replacing MongoDB with Postgres, BYOC control planes, and ingestion pipelines from scratch.

**What Datadog observed.** The four categories form a map with two axes. As work flowed across it, Datadog saw the work become more complex to generate on one axis and more ambiguous to verify on the other. Temper addresses verification: the agent's output is a specification, and the kernel verifies that specification and deploys the system it describes.